"Beneficiary & estate doc review" is one of seven checklist items under Planning Opportunities in the pre-meeting template of Anthropic's Claude for Financial Advisors plugin. It lists the documents uploaded during the period that the client review covers, and tax returns count among them. The information is given as the estate platform reports it.